**Worked Example: Four Messages Reach a Zoom Phone Smart Embed Listener**

The phone skill of the partner-built Zoom plugin, in the anthropics/knowledge-work-plugins repository, includes an example called the Smart Embed postMessage Bridge Pattern. It explains that Zoom Phone Smart Embed events and controls travel over `window.postMessage`, and it names origin validation, along with strict initialization order, as what reliability depends on. Its listener on the host page looks like this:

```javascript
const ZOOM_ORIGIN = 'https://applications.zoom.us';

window.addEventListener('message', (event) => {
  if (event.origin !== ZOOM_ORIGIN) return;
  const payload = event.data;
  if (!payload?.type) return;

  switch (payload.type) {
    case 'zp-call-ringing-event':
    case 'zp-call-connected-event':
    case 'zp-call-ended-event':
    case 'zp-call-log-completed-event':
      handlePhoneEvent(payload);
      break;
    default:
      break;
  }
});
```

Suppose four messages arrive.

*Message A* comes from some other origin and carries the type `zp-call-ended-event`. Its `event.origin` is not `https://applications.zoom.us`, so the listener returns before reading the payload.

*Message B* comes from the Zoom origin, but its data has no `type` field. The second check drops it.

*Message C* comes from the Zoom origin with the type `zp-call-connected-event`. That is one of the four routed types, alongside `zp-call-ringing-event`, `zp-call-ended-event` and `zp-call-log-completed-event`, so the payload goes to `handlePhoneEvent`.

*Message D* comes from the Zoom origin with a type outside those four. It lands in the default case, which does nothing. This matches the example's advice to keep the event dispatcher tolerant of new event types.

For events such as Message C, the example adds one more note: persist `event.id`, if it is present, for idempotency, meaning that handling the same event again does not repeat its effect.